**Handling the SDK Secret and tokens for Zoom Cobrowse**

Client code must never expose the SDK Secret, the credential that signs Zoom Cobrowse JWTs, and token generation belongs only on the server. Each token should also carry a reasonable expiration time, which the payload records in its `exp` claim. These three points make up the security guidance in the Cobrowse SDK authorization reference of the Zoom plugin for Claude.